"Gross margin of 65% vs. 60% in prior year" shows two habits expected in an initiation report written by Claude: numbers come first, and "vs." replaces "versus". The prose is also expected to quantify everything, offer specific examples, hold a professional tone and be free of typos and grammatical errors, while generic opening statements are avoided. Anthropic's initiating-coverage skill, in the anthropics/financial-services repository, collects these expectations under Writing Quality in its Task 5 report checklist.